Turning on `run_tools_eagerly` in Python, spelled `runToolsEagerly` in TypeScript, lets the Claude SDK tool runner (beta) execute a complete tool call before the turn has stopped. The call may therefore already have run when the turn ends with `schema_enforcement_failed`, the stop reason that models later than Claude 5.5 can give for a response that doesn't match your schema. For tools with side effects, leave the option off.